**My understanding is that Snowflake compared several models before putting Claude into Cortex Analyst. Is that right?**

Yes. Anthropic's case study on Snowflake says the company evaluated multiple AI models and then integrated Claude into Cortex Analyst, citing its exceptional performance in reasoning and coding. Cortex Analyst is the Snowflake tool that, among other things, converts natural language queries to SQL on complex databases. The model that Snowflake's Arun Agarwal, Lead Product Marketing Manager for Cortex AI, named when describing what impressed the company was Claude 3.5 Sonnet.